**Questions and answers about Hermoso in the Claude plugin marketplace**

**What is Hermoso?**
It is a plugin with a listing in the Claude plugin marketplace. By the listing's account, it lets a user carry out advertising and marketing work from Claude.

**How many connections come with it?**
Seven, according to the listing, which says that these Hermoso connections are bundled in a single plugin.

**What are the connections called?**
Five of the names are Creator Campaigns, Social Scheduler, Ads Manager, Ads Reporting and Ad Research. These five are only part of the set of seven.

**Is the plugin limited to advertising?**
No. The listing also describes website work: a user can take their own site live from Claude, together with their domain, email forwarding and payments.

**What does it claim for a site once that site is live?**
Hermoso's listing says that the user can "get it found in search engines and AI answers." The claim names both kinds of discovery.

**Can it handle posts?**
The listing states that users can publish and schedule their own posts from Claude.

**Does it cover work with creators?**
Yes. Running creator campaigns appears among the tasks that the listing says the plugin supports.